# Worked example: which KMS key does `prod-us-key` use?

An administrator remembers that the organization has an external key config with the display name `prod-us-key` and wants its AWS KMS key, region and IAM role. The tool for this is List External Keys, the beta Claude API endpoint at `GET /v1/organizations/external_keys`, which lists the configs of the calling organization. The request may include the optional `anthropic-version` header, and the administrator sends `2026-10-21`, the value used in Anthropic's examples.

Suppose the `data` array of the response contains this object, taken from the documented example:

```json
{
  "id": "ekey_01SDCCSbTxrXDpWc1phhtcfK",
  "attachment": {
    "type": "attached"
  },
  "created_at": "2024-10-30T23:58:27.427722Z",
  "display_name": "prod-us-key",
  "geo": "us",
  "provider_config": {
    "kms_arn": "arn:aws:kms:us-east-1:111122223333:key/abcd1234-5678-90ab-cdef-000011112222",
    "type": "aws",
    "region": "us-east-1",
    "role_arn": "arn:aws:iam::111122223333:role/anthropic-cmek"
  },
  "type": "external_key",
  "updated_at": "2024-10-30T23:58:27.427722Z",
  "user_profile_id": "uprof_01SDCCSbTxrXDpWc1phhtcfK"
}
```

The `display_name` confirms the match, and `id` gives the config's identifier. Two different `type` fields appear: the outer one, `external_key`, labels the object, and the one inside `provider_config`, `aws`, names the provider.

All three answers sit in `provider_config`. The KMS key's ARN is in `kms_arn`, the region `us-east-1` is in `region`, and the IAM role `anthropic-cmek` is named by `role_arn`. The remaining outer fields are `geo`, `attachment`, `user_profile_id`, `created_at` and `updated_at`.

With the response saved as `keys.json`, one `jq` filter extracts the provider details:

```bash
jq '.data[] | select(.display_name == "prod-us-key") | .provider_config' keys.json
```